A price-monitoring service wants its Claude Managed Agents agent to read one competitor's pricing page each session. The developer expected the agent to work out the address from the company name, but the fetch comes back as an error.

Since October 7, 2026, the `web_fetch` tool in Claude Managed Agents fetches only URLs that have already appeared in the session. The rule reduces the risk of data exfiltration. Places that count include the text of a user message, a `web_search` result, and a page that `web_fetch` returned earlier. An address found only in Claude's own output does not count and yields `url_not_in_prior_context`.

The direct fix is to send the URL in the text of a `user.message` event, for example: "Read https://example.com/pricing and list the plans." Links on the returned page then count as having appeared.